`kubectl apply` installs of a Claude Enterprise MCP tunnel, Kustomize included, always use one procedure to replace the certificate authority (CA): the one for a supplied server certificate, carried out with the Helm steps. A wider rule covers both these installs and Argo CD installs unless a step says otherwise: where a step gives no instructions for your tool, use the Helm instructions.